The `/explore-data` skill in Anthropic's data plugin (anthropics/knowledge-work-plugins) gives Claude different steps depending on where the data lives. When a data warehouse MCP server is connected, Claude is to resolve the table name, handling schema prefixes and suggesting matches if the name is ambiguous. It then queries table metadata, meaning column names, types and descriptions if available, and runs profiling queries against the live data. When the user provides a CSV, Excel, Parquet or JSON file, Claude is to read it, load it into a working dataset and infer column types from the data.